**Counting paused workers gives the wrong total**

An architecture firm's tool runs four agents in one session to review floor plans. Its code declares "out of funds" only after all four report a spending pause. On one job three report it, the fourth says it finished, and the banner never shows.

In Claude Managed Agents, a budget pause first appears on the stream as `session.thread_status_idle` with `stop_reason: budget_reached`, one event for each thread as it pauses. There is an exception. When a thread's final request both crosses the cap and finishes its turn, that thread reports `end_turn`, while the session still reports `budget_reached`. Tallying thread-level stop reasons can therefore miss the pause. The tool should key on the session-level `stop_reason`, which arrives in `session.status_idle` after the thread events and a `session.usage` snapshot.